**Q: I'm pretty new to Claude Desktop and I've just started poking around its built-in browser. My understanding is that if a page tries to connect to an app on my laptop, I get asked about it and it's my call. Have I got that right?**

You have. The first time an HTTPS site tries to reach an app on your computer, Claude Desktop's built-in browser asks you, and you decide whether to allow it. The same prompt appears the first time an HTTPS site tries to reach a device on your network. Your answer then stays in that site's Local network access setting, which is in the browser's menu.